**`roots/list` in MCP**

`roots/list` is the request a Model Context Protocol (MCP) server uses to retrieve a client's roots, meaning the filesystem directories and files the client considers relevant. In protocol version `2026-07-28`, where the Roots feature is deprecated, the server issues it while processing a client request: it sends back an `InputRequiredResult` and places the request inside that result's `inputRequests`. The input request looks like this:

```json
{
  "method": "roots/list"
}
```